The state overlay step of the wage-hour-qa skill, part of Anthropic's claude-for-legal employment-legal plugin, reminds Claude that many states differ from the FLSA through longer lookback periods, higher overtime multipliers such as daily overtime and double-time, and different regular-rate rules. Claude checks state wage-and-hour law for the identified jurisdiction and flags where it compounds federal law (a higher cap) or replaces it (a different rate). The skill lists California, New York, Massachusetts and Washington as the most frequent overlay hits.